An IT administrator at a logistics firm manages several hundred phones and tablets through Microsoft Intune. Some belong to the company and some belong to drivers and dispatchers who use their own. Staff keep asking for an AI assistant on these devices, and she wants a version her team can manage.

On October 5, 2026, Anthropic announced in the Claude changelog that Claude for Intune was available. It is meant for organizations that manage iPhones and iPads with Microsoft Intune, and it lets them give employees a managed Claude app. The app works on company devices and on personal ones, which covers her mixed fleet. It requires an Enterprise plan with SSO (single sign-on) set up for Claude.